**Saved chats, forced tools, batches, and advisors on the way to Claude Sonnet 5.6**

Picture a service that saves conversations, forces a tool call, runs batches, and uses an advisor. To run on Claude Sonnet 5.6, it replays each saved conversation through the account that originally produced it and trades the forced call for `auto` and strict tools. It also caps batch output at 128,000 tokens, replaces its advisor if the model rejects it, and treats encrypted advice as normal. That set of four is exactly the model-specific part of a migration from Claude Sonnet 5.